When a privacy policy promises one thing and a saved work product shows the team doing the opposite, leaving the policy unchanged would be a material misrepresentation. The same is true when processing is already happening and the policy covers none of it. That is the reasoning given by the policy-monitor skill in the privacy-legal plugin (anthropics/claude-for-legal on GitHub), and during a sweep of the team's saved outputs it labels a gap of either kind a REQUIRED update.